A billing pattern that matches a known scheme does not prove that anyone intended to defraud; intent gets determined later, through investigation or legal process. For that reason, referrals describe "indicators consistent with [scheme]" instead of labeling anything "fraud." This wording rule belongs to the `fraud-detection` skill in Anthropic's anthropics/healthcare repository, which screens Medicare and Medicaid claims and calls the phrasing standard language for special investigations units (SIUs).